Every Monday, the office manager of a small landscaping company opens several files of job records, pulls figures out of each, and updates a running summary file. The chore is the same each week, and he asks whether Claude could take on this kind of work on his computer.

The marketplace listing for Filesystem, an extension that lets Claude read and write local files directly, says it can be useful for tasks such as file management, data processing and automation of repetitive tasks. His weekly routine touches all three.

The fit comes from what the extension's tools can be used for. They navigate directories (folders), which covers finding the job records. They read file contents, which covers getting at the figures. They also write new files or modify existing ones, so the output can go into a fresh summary or into the one he already keeps.